Amazon Bedrock (bedrock-runtime) and Amazon Bedrock are separate offerings with different preserved thinking support. Preserved thinking determines whether Claude can use thinking blocks returned from earlier turns. In the Messages API, bedrock-runtime lists all nine models that have the feature: Claude Fable 5.2 and 5.1, Mythos 5.2 and 5.1, Opus 5.6 and 5.5, Sonnet 5.6 and 5.5, and Haiku 5.5. Amazon Bedrock lists only Claude Fable 5.1, Claude Opus 5.5, Claude Sonnet 5.5, and Claude Haiku 5.5. Managed Agents is listed on neither.